To find out why Claude cannot reach a private MCP server through an Anthropic MCP tunnel on Docker Compose, work in a fixed order: outbound connection, then the inner TLS handshake, then routing to the upstream server. Token and edge-reachability trouble shows up in `docker compose logs cloudflared`, the tunnel agent's log, while config, certificate and routing trouble appears in `docker compose logs mcp-proxy`, the log of Anthropic's proxy. This order and these two logs come from `/create-docker-mcp-tunnel` in the mcp-tunnels plugin (anthropics/claude-plugins-official).